Deciding which outside data a question calls for is Claude's job during tool use, the process that lets it work with external information. Claude examines the question it was sent, identifies the specific data it lacks, and sends a message asking the developer's server for that data; the fetching itself is left to the server. This message from Claude to the server is known as the tool request. It comes after the initial request and before data retrieval in the flow taught for Claude with Amazon Bedrock.